**Test plan: the per-user override wrapper**

This plan covers an internal Python SDK wrapper around the Spend Limits API, which only Claude Enterprise organizations can use. A per-user override is a spend limit set on one member in place of the default that the member would inherit. The tests run in a USD organization with an Enterprise Admin API key that holds `read:spend_limits` and `write:spend_limits`.

```python
client = anthropic.Anthropic()
limits = client.beta.organization.spend_limits

created = limits.set(
    scope={"type": "user", "user_id": "user_01AbCdEfGh"}, amount="75000"
)
fetched = limits.retrieve(created.id)
updated = limits.set(
    scope={"type": "user", "user_id": "user_01AbCdEfGh"}, amount="90000"
)
deleted = limits.delete(updated.id)
```

**Test 1, create.** Amounts are strings in cents, so `"75000"` is a $750.00 cap. Expect a `spend_limit` object with `id` (shaped like `spl_01RsTuVwXyZaBcDeFgHiJk`), `created_at`, `updated_at`, `scope`, `amount`, `currency`, and a `period` of `"monthly"`.

**Test 2, read back.** `retrieve` maps to `GET /v1/organizations/spend_limits/{spend_limit_id}` and needs only the read scope. Expect `fetched.amount` to equal `"75000"`. The same call inspects whichever configured row a `spend_limit_id` field refers to, such as the field in a member's effective spend limit row.

**Test 3, change.** No delete comes before the second `set`. `POST /v1/organizations/spend_limits` is an upsert keyed on `(scope, period)` and needs the write scope, so expect the existing override to be overwritten in place with `"90000"` ($900.00).

**Test 4, remove.** `delete` maps to `DELETE /v1/organizations/spend_limits/{spend_limit_id}`, needs the write scope, and takes the spend limit's ID. Expect `deleted.id` to match it, and expect the member to fall back to any inherited seat-tier, group, or organization default.